`result.error.type` classifies a failed dynamic workflow run on the `workflow_run.status_ended` event in Claude Managed Agents (beta). Its values are:

- `timeout_error`: the run's lifetime passed.
- `program_error`: the workflow failed.
- `thread_limit_error`: the run went over its thread limit.
- `unknown_error`: the server couldn't continue the run, the run exceeded one of the server's further limits on a workflow, or the session terminated on an unrecoverable error.

The field can gain new values. Handle an unrecognized one as a generic failure; `result.type` remains `"error"` in that case.